After handing out four research briefs, Amara's lead agent has nothing to do until results come back, and she has been considering a dummy "sleep" tool so it can pause. The Python recipe "Multi-agent teams under latency pressure and budgets" in the Claude Cookbook has a client-side tool for this, `wait_for_message`. It takes no parameters and blocks until another agent messages the caller or a helper finishes. The recipe's `tool` helper takes a name, description, properties and required list:

```python
WAIT_FOR_MESSAGE = tool(
    "wait_for_message",
    "Block until another agent messages you or a helper finishes. Messages also arrive appended "
    "to the result of any other tool call.",
    {},
    [],
)
```

The recipe's handler gives up after 90 seconds and returns `no messages yet (waited 90s)`. A busy agent does not need to call this tool to get its mail, because messages also arrive appended to the result of any other tool call.